**Q: Do I need `disableAutoUpdates` to stop the Claude Code engine inside Claude Desktop on 3P from upgrading itself?**

No. The embedded Claude Code engine never self-updates, whatever this key says, because the app's own updater manages its version. What `disableAutoUpdates` changes in Code is plugins: it stops automatic plugin updates in local Code sessions. One exception matters if you want plugin versions frozen. A user who sets Claude Code's `FORCE_AUTOUPDATE_PLUGINS` variable isn't held back by the key, so automatic plugin updates can continue for that person. The `disableNonessentialTelemetry` key in Claude Desktop on 3P stops those plugin updates too, with the same exception.